Aisha's startup hosts online cooking classes, and its traffic passes through Cloudflare Workers. Her embedded Zoom calls need two cross-origin headers, and she would like the Worker to add them to responses on their way out.

The Zoom plugin for Claude, a partner-built plugin in Anthropic's knowledge-work-plugins repository, shows the pattern in its "Web SDK Embedding" guide:

```javascript
addEventListener('fetch', event => {
  event.respondWith(handleRequest(event.request));
});

async function handleRequest(request) {
  const response = await fetch(request);
  const newResponse = new Response(response.body, response);
  newResponse.headers.set('Cross-Origin-Opener-Policy', 'same-origin');
  newResponse.headers.set('Cross-Origin-Embedder-Policy', 'require-corp');
  return newResponse;
}
```

The Worker handles the `fetch` event, fetches the original request, and copies the result with `new Response(response.body, response)`. It then sets the COOP and COEP headers on the copy with `headers.set` and returns that copy. The guide requires both headers for cross-origin embedding with SharedArrayBuffer.